Claude Haiku 4.5 keeps only the thinking blocks of the turn in progress by default. A thinking block holds Claude's reasoning and is sent back with the conversation history. As soon as the developer sends a user message that isn't a tool result, the model strips the earlier blocks. Four more models share this default on platforms that still serve them: Claude Sonnet 4.5, Claude Opus 4.1, Claude Opus 4 and Claude Sonnet 4.